**`OfText` with `BetaManagedAgentsTextBlockParam` in a tool result (Go SDK, beta)**

`OfText` is the variant of `anthropic.BetaManagedAgentsUserCustomToolResultEventParamsContentUnion` that carries plain text in a Claude Managed Agents custom tool result. It takes a pointer to `anthropic.BetaManagedAgentsTextBlockParam`, whose `Text` field holds the string. The union sits in the `Content` slice of `anthropic.BetaManagedAgentsUserCustomToolResultEventParams`. Such a result is sent only for permitted calls: an `evaluated_permission` of `ask` needs confirmation first, and `deny` receives no result.

```go
Content: []anthropic.BetaManagedAgentsUserCustomToolResultEventParamsContentUnion{{
    OfText: &anthropic.BetaManagedAgentsTextBlockParam{Text: "All 42 tests passed."},
}},
```